**Q: I assumed `analysis_use_code_execution` in the commerce-agents merchant agent works on whatever platform I deploy to. Is that so, and what does analysis look like on the Agent SDK?**

That assumption is mistaken. In anthropics/commerce-agents, `analysis_use_code_execution` mounts the hosted sandbox and works on the Anthropic API only, which includes a Foundry deployment hosted on Anthropic. The option that works everywhere is the query method, in which the backend implements `MerchantBackend.execute_analysis_query`; the repository covers this in `docs/deployment.md`.

On the Agent SDK, the same analysis contract takes the form of a subagent whose tools are exactly the read tools. It is built by `build_analysis_agent` in `merchant_agent_sdk/agent.py`.